Zip has a plugin listing in the Claude Marketplace at claude.com/marketplace/plugins/zip. The listing describes Zip as "the AI for Procurement platform" and offers a way to look up purchase requests, approvals, vendors, purchase orders and invoices in Zip directly from Claude. An "Add to Claude" button on the page is the entry point for adding the plugin.